**Briefing: the built-in browser in Claude Desktop on third-party (3P)**

On Sep 17, 2026, Anthropic's Claude changelog announced that a built-in browser was available in Claude Desktop on third-party (3P). The entry was filed under the Desktop surface and the IT and admins department, and it said that admins could now turn the browser on for Cowork and Code sessions.

*Which version of the app.* Claude Desktop on third-party, abbreviated 3P, sends model inference through a provider that the organization configures. The announcement concerns this form of Claude Desktop.

*What the browser lets people do.* With the built-in browser, people can direct Claude to act on the sites they work in. The changelog names four kinds of action: reading pages, clicking, typing, and filling in forms. In each case it is the person who directs Claude to take the action.

*Default state.* The feature starts switched off. An organization running Claude Desktop on 3P does not have the built-in browser until it is turned on. After that, the app gains a Browser pane, which is where people sign in to sites.

*Who acts.* Enabling the browser is a step for admins, while the signing in and the directing of Claude are done by the people working in Cowork and Code sessions.